Two prefixes, `clone_` and `injection_`, account for every tool name shown on one Claude marketplace listing for a product demo plugin. Names such as `clone_get`, `clone_list`, `clone_path_get` and `clone_session_end` belong to the first group, while the remaining tools start with `injection_`. The plugin whose tools are named this way is Reprise, a builder of product tours and live sales demos.